**Request details in a self-hosted Agent Proxy check**

A check is the description of a Claude Code session's request that the self-hosted Agent Proxy sends to Anthropic before forwarding it. For a single request, the check lists the method, scheme, host, port, path, and content length, and those are only some of the details it holds. Alongside them travel a random request ID and the features that the proxy supports.